**Design note: accepting a task-augmented request (MCP SEP-1686)**

This note covers the intake path of a receiver built to SEP-1686, the Model Context Protocol (MCP) Tasks proposal created on 2025-10-20. The proposal is a historical record of the experimental tasks feature in the `2025-11-25` specification and omits later changes. A requestor asks for a task by placing a self-generated task ID in the request's `_meta`. Here `some_method` stands for any request method:

```json
{
  "jsonrpc": "2.0",
  "id": 1,
  "method": "some_method",
  "params": {
    "_meta": {
      "modelcontextprotocol.io/task": {
        "taskId": "786512e2-9e0d-44bd-8f29-789f320fe840",
        "keepAlive": 60000
      }
    }
  }
}
```

**Support check.** The receiver MAY decide which request types can run as tasks. For a request it does not support as a task, rejection is wrong: it MUST ignore the task metadata and process the request normally.

**ID check.** A task ID MUST be a string and SHOULD be unique among all tasks the receiver controls. Checking the incoming ID against existing tasks is optional, something the receiver MAY do.

**Initial status.** The new task MUST be created as `submitted`. From there it can proceed to `working`, `input_required`, `completed`, `failed`, `cancelled` or `unknown`. For work that finishes at once, the receiver MAY mark it `completed` directly.

**Message tagging.** Creation uses the `modelcontextprotocol.io/task` key, while related traffic uses a different one. All requests, notifications and responses related to the task MUST include `modelcontextprotocol.io/related-task` in `_meta`, an object whose `taskId` matches the task. An elicitation needed by a task-augmented tool call, for example, MUST carry that tool call's task ID.